# Glossary: terms from Prosper Global's work with Claude

These entries explain terms as Nayid Orozco, who manages the Claude deployment at the humanitarian organization Prosper Global, used them in a Q&A with Anthropic.

**DHIS2.** The health information system that Prosper Global supports for Pakistan's national TB program, across 7 provinces and more than 15,000 facilities. Prosper Global reported that Claude helped its team diagnose a complex failure in the system within one conversation, a job it said would normally occupy a senior developer for several days, if not weeks.

**Field team needs.** Four things Prosper Global learned that field teams require when brought on board in new contexts: persistent context, version-aware accuracy on technical systems, a low-bandwidth option for remote districts, and short practical training in place of long sessions.

**Human oversight.** One of two protections for communities, alongside data handling. Orozco said a human was kept in every loop that mattered.

**Indicator framework.** The metrics by which program outcomes are measured. Claude worked through a full one with an impact statement, four outcomes, and fourteen outputs.

**Persistent context.** What spares a team from rebuilding background in every session.

**Privacy impact assessment.** The formal document in which Prosper Global recorded its data practices. According to Orozco, inputs and outputs are held for a default period for abuse detection and then deleted, and Enterprise commercial terms mean customer data never trains the models.

**Redaction.** Prosper Global screens and redacts direct identifiers and the most sensitive content before anything enters Claude.

**Thought partner.** The phrase one advisor used for Claude after the indicator framework work. What surprised Orozco most about staff was how often this description replaced "productivity tool."